# Decision guide: where to place a gate in Claude Code

Claude Code hooks attach to lifecycle events, and several events fire before an action takes effect. Pick the event by what you want to inspect or stop.

**A tool call, such as a Bash command.** Use `PreToolUse`, which fires before the call executes and can block it. For a command hook that signals only through its exit code, exit 2 denies the call and Claude sees the hook's stderr, while exit 0 reports no decision. The other tool-call events arrive after the fact: `PostToolUse` follows a success, `PostToolUseFailure` follows a failure, and `PostToolBatch` follows a full batch of parallel calls, before the next model call.

**A permission question.** Use `PermissionRequest`, which fires when a tool call needs a permission decision.

**A shell command that a skill injects.** Use `PreSkillShellCommand`. It fires before the injected command runs and can block that command.

**A typed command that expands into a prompt.** Use `UserPromptExpansion`. It fires at the expansion, before the result reaches Claude, and can block the expansion.

**Any submitted prompt.** Use `UserPromptSubmit`, which fires before Claude processes the prompt. Expect it also on turns that Claude Code starts on its own.

**A change of model.** Use `PreModelSwitch`, which fires before Claude Code applies a switch that you or a client requested and can block it. `PostModelSwitch` fires after the session's model changes and includes changes Claude Code makes itself, such as restoring the model on resume.